**Q: When does a diligence category qualify for sending to Luminance or Kira under the claude-for-legal corporate-legal plugin?**

The plugin's ai-tool-handoff skill sets three conditions, and all of them must hold. First, the category has more than 50 documents, since below that it is faster to just read them. Second, the extraction target is a clause type the tool is good at: change of control, assignment, exclusivity, MFN (most favored nation), termination or auto-renewal. Third, the documents are reasonably uniform, for example all customer contracts on similar paper, and not a mix of contracts, letters and board minutes.

A folder of 200 mixed letters and minutes would pass the count but fail on uniformity. Forty uniform customer contracts would fail on the count.